Rosa develops software for a grocery distributor, where staff retype scanned delivery forms, squint at supplier slide decks and copy figures off food packaging by hand.

Claude's vision capability, which analyzes images sent through the Claude API, suits all three chores. The Claude Cookbook covers them in recipes by Alex Albert. Rosa begins with "Getting started - how to pass images into Claude" (March 2024), a tutorial on passing images to the API. For the forms, "How to transcribe documents with Claude" (March 2024) extracts and structures text from images and PDFs. For the decks, "Working with charts, graphs, and slide decks" (March 2024) extracts insights from charts, graphs and presentations.

The packaging job matches "Using vision with tools" (May 2024), which combines vision with tools to extract structured data from images such as nutrition labels.